Failure halfway through a CI apply does not leave the lockfile empty-handed. Say the `ant` CLI's `ant apply` creates two Claude API agents and then fails on a third file: `claude-lock.json`, the file that maps your resource files to resource IDs, already lists the two agents. That record only helps the next run if it lands on the default branch, so the job must commit it after a failed apply just as it would after a clean one. In GitHub Actions, the setting that achieves this is `if: always()` on the commit step.